After extending company policy to the Linux distributions on Windows workstations, a platform engineer named Ife wants proof that it arrived. Her current method is to ask Claude to try forbidden commands one at a time and see what gets blocked.

The Claude Code CLI offers a direct check. Ife opens the WSL distribution, starts the CLI there, and runs:

```text
/status
```

She then reads the `Setting sources` line to verify that managed settings, the organization policy that takes precedence over local developer configuration, apply to WSL sessions.

Running the command inside the distribution matters. A WSL session's Claude Code process resolves managed settings through the WSL path, which by default reads only `/etc/claude-code`. Policy held in the HKLM registry or the `C:\Program Files\ClaudeCode` file reaches it only when `wslInheritsWindowsSettings: true` is deployed in one of those two places.